**Q: What if I can't use those mid-conversation system messages that expire? My Claude agent still needs to keep people posted on long tasks.**

Put the request in the system prompt: ask Claude there to give the user regular updates during long turns. That is the fallback on Claude Platform wherever turn-scoped system messages aren't available. A turn-scoped system message is a `system` entry in `messages` with `"clear_at": "next_user_message"`, and its instruction lasts until the next user message. Where you do have it, the beta reminder pattern counts tool-calling steps that show the user nothing and sends the message only after several of them. The system prompt approach replaces that conditional nudge with a standing instruction to report regularly.